Diego has a hook in Claude Code that should run only for log-tailing commands. His condition works when the command goes through the Bash tool, and he wants the same filter for shell commands run by the Monitor tool.

Claude Code version 2.1.314 changed hook `if` conditions to support this. A condition that names Monitor now matches the Monitor tool's shell commands in the same way a condition that names Bash matches Bash's commands. The two forms look alike:

```
Bash(tail *)
Monitor(tail *)
```

The first matches `tail` commands run by Bash, and the second matches `tail` commands run by Monitor. Diego can carry his pattern over by writing `Monitor(tail *)` as the hook's `if` condition, keeping the same text inside the parentheses.